**Could the orchestrator's loop run forever if Claude keeps calling tools? What are its ways out?**

It can't, because the main loop in Anthropic's Python orchestration mode example for the Claude API is `for _ in range(MAX_MAIN_TURNS)`. Exhausting it returns "(hit the main loop turn limit before finishing)". Each iteration appends the assistant content to `messages` and then reads `stop_reason`:

```python
if response.stop_reason == "pause_turn":
    continue
calls = any(block.type == "tool_use" for block in response.content)
if response.stop_reason not in ("tool_use", "max_tokens") or not calls:
    text = "".join(
        block.text for block in response.content if block.type == "text"
    )
    return text
```

A `pause_turn` re-sends the conversation. A `tool_use` or `max_tokens` stop containing at least one `tool_use` block moves on to tool handling. Every other case, including `max_tokens` without tool calls, returns the joined text blocks.